# Code review: a Python check for a customer's EFS status

The function under review belongs to a platform that offers Enterprise Frontier Safeguards (EFS) on Claude Platform and marks its eligible customers. It receives one user profile that was retrieved with a beta whose name starts with `user-profiles-`, and with no other beta.

```python
def next_action(profile):
    if profile.programs.efs is not None:
        return "has status"
    if not profile.policy_attestations:
        return "mark customer"
    return "wait"
```

**Comment 1: the status read is unreliable.** Some `user-profiles-` betas leave out `programs`, the field that holds the EFS status. Retrieve the individual profile without any such beta before testing `programs.efs`.

**Comment 2: an empty `policy_attestations` proves nothing here.** This field shows the mark, the record that a customer is eligible. Without the `platform-efs-attestation-2026-11-05` beta it might be empty, so retrieve the profile with that beta before deciding. If a later change filters marks by type, keep `unspecified`: a mark made in the Claude Console might have that type and is valid. Ports of this function need other spellings, `policyAttestations` in Java and PHP and `PolicyAttestations` in C# and Go.

**Comment 3: "mark customer" is returned too freely.** Marking is right only for an unmarked customer whom the platform found eligible. The function must also exclude the user profile that represents the whole application, which shouldn't be marked.

**Comment 4: "wait" is the wrong final branch.** A marked customer whose `programs.efs` is still `None` on a clean read is a question for the Anthropic account team.

**Comment 5: check the dependency version.** The samples for marking customers and for the eligibility list need the latest client SDK or `ant` CLI, so update before building the marking step on them.